**How does the stakeholder-update skill in Anthropic's product-management plugin structure a written record of a decision?**

It uses an Architecture Decision Record (ADR), a document that preserves an important decision for future reference. The format is a title plus five sections:

```
# [Decision Title]

## Status
[Proposed / Accepted / Deprecated / Superseded by ADR-XXX]

## Context
## Decision
## Consequences
## Alternatives Considered
```

Context describes the situation and the forces at play. Decision states plainly what was decided. Consequences covers positive effects, negative effects or accepted tradeoffs, and what the choice enables or prevents in the future. Alternatives Considered lists each option evaluated, what it was and why it was rejected.